`ant messages create` and `ant models list` are two basic commands of the Anthropic CLI. The first sends Claude a message, taking the model in `--model`, the token limit in `--max-tokens` and the message in `--message`, written here in relaxed YAML with unquoted keys. The second lists models.

```sh
ant messages create --model claude-opus-5-6 --max-tokens 1024 --message '{role: user, content: "Hello"}'
ant models list
```